**Artifact and workspace-wide skill sharing for an "Ask the Company" agent**

Publishing as an artifact and sharing the skill workspace-wide are two ways to distribute an "Ask the Company" agent built in Claude Cowork. The artifact, published once the agent answers your test questions well, gives anyone in the organization one link to ask. The `/ask-the-company` skill carries your sources, your routing table (the reference files consulted before any other search) and your confidence rules, so sharing it across the workspace has every engineer asking the company the same way.